A resumption token in Resumable Messages, the Claude API beta with the header `resumption-2026-10-08`, is limited in two ways: it has a lifetime and it has a size. The token arrives in `stop_details.resumption` when a paused response can be resumed:

```json
{"type": "available", "token": "..."}
```

In a stream it is delivered in the `message_delta` event. Code that keeps the token should account for the lifetime when scheduling the resuming request and for the size when choosing where to store it.